Before letting her staff change shared dashboards by chatting with Claude, a head of accounting has two questions. Could a change go beyond what the account allows? And if a dashboard looks different next week, is there a record of how it changed?

Millentic's listing in the Claude marketplace speaks to both points about the Millentic connector. On the first, it states that "every change follows your account’s permissions." Work that Claude does through the connector is thus bound by the permissions of the Millentic account.

On the second, the listing says that resources keep a full revision history, so the revisions of a resource are retained. Both statements are the Millentic listing's own claims about the product.